`ask-how-others-handle-this` is a skill included in SuperMe, a plugin in the Claude marketplace. Its description says to use it whenever the user asks what to do, how to handle something, whether to do it, or how others have handled it in their business, work or career. A casual question is enough, such as "what do you think" or "should I".